Which ratios matter most, which peers are appropriate, and how information should be presented are nuances that general AI models often miss, even when they may grasp the standard line items of a 10-K. That is the view of Rogo's Head of Product, Strib Walker, given when Anthropic asked what most people get wrong about applying AI to finance. He argued that the field needs very bespoke tools, since correctness depends on specialty, firm, industry, team, and even the preferences of individual seniors, and he called the gap between "looks right" and "is right" enormous.